Before each seasonal sale, a ticket-resale site's deploy script raises the rate limits of its production Claude workspace through the Admin API, then reads the response to confirm what was applied. With the `anthropic-version` header moved to `2026-10-21`, the confirmation step crashes on a missing `group_type` key.

Claude API version `2026-10-21` removed `group_type` in three places: organization rate-limit entries, workspace rate-limit entries, and the response to setting a workspace's rate limits. The replacement is `group.type`, a `type` field nested inside a `group` object. The Python change is one lookup:

```python
# before 2026-10-21
kind = entry["group_type"]

# on 2026-10-21
kind = entry["group"]["type"]
```

Because the removal covers reading as well as setting, the developer also updates the script's earlier step that lists the organization's limits and the workspace's limits.